# Migration Memo: Where Moving from Claude Fable 5.1 to Claude Fable 5.2 Helps

**Context.** A team runs two Claude Managed Agents jobs that hunt for bugs in a large Python codebase. Job A uses Claude Fable 5.1 alone. Job B uses Claude Fable 5.1 as an orchestrator, meaning it hands each part of the code to a subagent. The evidence below is Anthropic's internal defect-search benchmark (130 planted defects, ten runs per configuration, mean F1 and mean cost per run). Its Claude Fable 5.2 runs took place November 3 to 4, 2026, before release.

**Job A: test the upgrade first.** Running alone, the newer model won on both score and price at matching effort.

| Effort | Claude Fable 5.2 gain over Claude Fable 5.1 | Cost reduction |
| --- | --- | --- |
| `low` | 3.6 points | 32% |
| `medium` | 3.8 points | 37% |
| `high` | 6.1 points | 21% |

**Job B: expect a smaller change.** With Claude Sonnet 5.5 subagents and the orchestrator at `high`, Claude Fable 5.1 scored 0.825 for $172 USD and Claude Fable 5.2 scored 0.833 for $165 USD. A third candidate deserves a trial here: Claude Opus 5.5 orchestrating the same subagents scored 0.831 for $139 USD. Claude Fable 5.2 cost 19% more than Claude Opus 5.5 for a 0.2-point lead whose 95% interval includes zero.

**If Job B switches to Claude Haiku 5.5 subagents.** The bill falls and so does the score: 0.687 ($88 USD) under Claude Fable 5.1, 0.716 ($85 USD) under Claude Fable 5.2, and 0.677 ($47 USD) under Claude Opus 5.5. The newer orchestrator did not close the gap to Claude Sonnet 5.5 subagents.